The office manager of a small architecture firm looks after a mixed set of computers: the designers work on Macs and the front desk uses Windows PCs. People on both kinds of machine have hit the same Claude Cowork message about a process already running, and he wonders whether he needs a different remedy for each group.

One plugin covers both groups. Cowork Session Fixer, listed in the Claude marketplace, states its platform support directly: "Works on Windows and macOS." The plugin targets the "RPC error: process with name already running" bug in Claude Cowork, which it fixes by finding orphaned (left-behind) session processes and clearing them. He can therefore point the designers and the front desk to the same listing, where the "Add to Claude" link is found.